**Q: One of my Claude chats has a title that doesn't describe it anymore. It started as a recipe question and turned into planning a whole dinner party. I assume titles are fixed and I'd have to start a new chat to get a better one?**

No new chat is needed, because conversation names in the Claude app can be changed. Open your dinner party conversation and look at the top of the screen, where its current name appears. Click that name, and options for the conversation will show up. Select "Rename" from them.

"Delete" appears among the same options, so choose "Rename" when you only want a different title for the conversation.